**Architecture review question: what is the real isolation unit for custom Skills if many client companies share our Claude-based product?**

The workspace. Custom Agent Skills uploaded through the Skills API are reachable by any API key with access to their workspace, and they aren't scoped to end users, conversations or sessions. A multitenant platform should therefore create a separate workspace for each tenant, which gives each tenant's Skills hard isolation from every other tenant.

Two platforms need an extra check first, because the cloud provider's IAM controls workspace access there: Claude Platform on AWS and Claude Models on Google Cloud (Anthropic managed). On AWS, an IAM policy can name a workspace. On Google Cloud, an IAM role covers every workspace in the project. Review that access model before relying on workspaces to separate tenants.